**Running Claude Code without routine prompts but with a check**

Letting Claude proceed in the Code tab of Claude Desktop without routine approval requests, while still screening its actions, is the job of one permission mode. Most shell commands and network requests pass through a classifier in the background first, which tests whether each aligns with your request. The mode appears as **Auto** in the selector and `auto` in settings. It works with Opus 4.6 or later, Sonnet 4.6 or later, Haiku 5.5, or a Fable model, unless an administrator has disabled it.